**The Anthropic account team and commercial pricing**

An Anthropic account team is the contact for commercial pricing on the Claude API, which means pricing that isn't set by a request parameter, such as committed-use discounts. The Claude Cookbook guide "Cost Optimization on the Claude API" advises customers to have that conversation if their steady-state spend is material. Such pricing lies outside the guide's scope, which is limited to API levers like prompt caching and the Batch API.